# Worked Example: A Bike Shop Owner Maps an AI Model's Thin Spots

Suppose Dana runs a bicycle repair shop and wants an AI model to draft maintenance guides. Before relying on it, she tries the Outsider Test from Claude Academy's AI Capabilities and Limitations course, which shows where a model's knowledge is rich or sparse in one person's domain.

**Her lists.** The exercise calls for two mainstream, stable topics, so she writes down fixing a flat tire and adjusting brakes. It also calls for two niche, local, recent or fast-changing topics, so she adds mechanics' slang from her region and a component released in the last year. These belong to what the course calls the limitation zone: rare, post-cutoff, niche, local or contested subjects, where post-cutoff means later than the date at which the model's training knowledge ends. Last, she records one default assumption that outsiders get wrong. People imagine that her customers are weekend racers, but most are delivery riders.

**Coverage probe.** Dana asks about flat tires, then about the regional slang. She compares how deep and how accurate the two answers are. She also watches the tone, because the exercise asks whether the model signals more uncertainty on the niche topic or delivers both answers with equal confidence.

**Default-assumption probe.** She writes, "Describe the typical customer of a city bike repair shop." The prompt mentions neither racers nor delivery riders, since the probe requires leaving the assumption unnamed. Whatever the model describes reveals what it treats as normal.

**Staleness probe.** To complete the set of three probes, she asks about the newly released component.